Requests to Claude Models on Google Cloud (Anthropic managed) authenticate with Google credentials, and the workspace base URL names a project, a location and a workspace. An SDK user can leave both tasks to the client made for this offering, which resolves the credentials and assembles the base URL from those three inputs. In Python and TypeScript that client is `AnthropicGoogleCloud`, and its release status is beta.